**I left a Claude Code session running on my desktop with Remote Control on. Now I'm looking at it in the Claude app and I'd love to branch off and try a different approach. Can I fork it from here, and where would the copy run?**

You can. Claude Code 2.1.273 (September 15, 2026) added forking from the Claude app for Remote Control sessions, meaning sessions started in either of two ways: with the command-line flag, or with the `/remote-control` slash command.

```bash
claude --remote-control
```

As released, the fork ran as a background session on your computer. The Claude app was where you triggered the fork, and your own machine was where the new session executed. To see whether your install is 2.1.273 or later, run `claude --version`.